**Walkthrough: how a question moves through L'Oréal's multi-agent analytics system**

L'Oréal's conversational analytics system turns natural language questions into data insights and visualizations. Claude serves as its main orchestrator, the component that directs 15+ specialized agents, each built for a specific function. Consider an employee whose question involves a product, a geography and a calculation.

1. **Choosing agents.** Claude reads the question and determines which specialized agents to engage.
2. **Product dimension.** The product part is delegated to the product master data agent.
3. **Geography.** The geography master data agent handles the geographic part.
4. **Data access.** Claude coordinates with semantic API agents and data retrieval systems. The system queries L'Oréal's Beauty Tech Data Platform in natural language and manages user identity and access controls while doing so.
5. **Calculation.** The math is routed to a dedicated calculator agent.
6. **Synthesis.** Claude, having coordinated the agents' work, combines their results into a clear answer with supporting data visualizations.

The numbering is for readability only; the agents involved depend on what the user asked.

L'Oréal chose this division of labor over relying on a single model for all tasks. According to the Claude Platform case study on L'Oréal, the architecture helps mitigate potential accuracy issues: specific types of queries go to purpose-built agents, and Claude manages the overall workflow and synthesizes what comes back. Thomas Menard, Head of Agentic Platform and LAB at L'Oréal, addressed the point directly: "Risk of hallucination has been tracked by the team and mitigated."